**Zoom Windows SDK: auth code 3 vs code 10?**

Both concern the JWT (JSON Web Token) that a Meeting SDK app authenticates with, and both appear in the `AuthResult` table of the Zoom plugin, a partner-built Claude plugin in Anthropic's knowledge-work-plugins repository. `AuthResult` is the value that the SDK delivers to the `onAuthenticationReturn` callback. Code 3 is `AUTHRET_JWTTOKENWRONG`, meaning that the JWT is invalid, and the listed solution is to regenerate the token. Code 10 is `AUTHRET_JWTTOKENEXPIRED`, meaning that the JWT has expired, and the listed solution is to generate a fresh token.